No client secret is involved when developers log in from a terminal to a self-hosted Claude Managed Agents server. The sign-in relies on the authorization code grant with PKCE, and the registered redirect URI is `http://127.0.0.1/callback` unless the identity provider is one that needs another form. An administrator setting this up in the identity provider registers the type of application that fits these settings: a native ("public") application.